The capabilities available to members with custom roles in a Claude Enterprise organization depend on group membership, and so do group spend limits. With SCIM provisioning, those groups are pushed from the identity provider to the WorkOS integration. To bring the organization's list of SCIM groups and their members up to date on demand, an admin triggers a manual sync and selects groups, which runs a group sync.